"More direct and grounded" and "more conversational" describe two shifts in how Claude's latest models communicate compared with previous models. The first means progress reports based on facts rather than self-celebratory updates. The second means language that is slightly more fluent and colloquial and less machine-like. These are defaults, and some models differ from them. Claude Opus 5, Claude Fable 5.1 and Claude Fable 5.2 are examples, so check the prompting guide for the model you use.